**Mods fall under an organization's plugin controls in Claude Code**

A mod, which runs code inside Claude Code with the permissions of the user who installed it, is a plugin. The ways an organization manages plugins therefore apply to any plugin that holds a mod. These include auditing which plugins load across the fleet, setting update policy for a reviewed plugin, seeding containers and CI, and hosting a marketplace of mods that users may install. A managed settings file that allows only the organization's mods can be combined with marketplace restrictions to also limit which marketplaces users can add.